In the TRES Finance `setSpecIdRules` mutation, used by the tres-cost-basis skill for Claude Code, `subTransactionId` identifies the outflow (disposal) sub-transaction. Each rule has three fields. `disposedLotSubTransactionId` is the inflow (acquisition) sub-transaction to use as the cost lot, `amount` is how much of that lot to dispose, and `priority` is the processing order, where 1 is first.

```json
{
  "subTransactionId": "12345",
  "specIdRules": [
    { "disposedLotSubTransactionId": "67890", "amount": 1.5, "priority": 1 },
    { "disposedLotSubTransactionId": "67891", "amount": 0.5, "priority": 2 }
  ]
}
```